# Troubleshooting a timed, deadline-bound stream on the Claude API (Python SDK)

These entries concern `timed_stream()`, the measurement helper in the Claude Cookbook's latency optimization notebook. Its opening logic is excerpted here, where `deadline` is a `time.perf_counter()` reading:

```python
api = client.beta.messages if "betas" in request else client.messages
start = time.perf_counter()
if deadline is not None:
    if start >= deadline:
        raise TimeoutError
    request["timeout"] = deadline - start
with api.stream(**request) as stream:
    ...  # consume events and record timings
```

**A call ended in `TimeoutError` and was never retried.** That is the intended behavior. The helper hands the remaining time to the request as `timeout`, cuts the reply off when the deadline arrives and raises without another attempt.

**A call finished later than its deadline.** Check whether the connection went completely silent. Such a connection ends only after no data has arrived for a period equal to the time that remained when the request was sent. If 20 seconds remained at send time and data stopped 15 seconds in, the call can last until about second 35.

**A beta request uses the wrong namespace.** In the Anthropic Python SDK, requests that include `betas` go through `client.beta.messages`, while the rest go through `client.messages`. The first line of the excerpt selects between them, so confirm that `betas` is a key of `request` before that line runs.

**The results contain no tokens-per-second figure.** The helper does not time that rate. From a clock started just before sending, it marks the first thinking text, the first answer text (time to first token, TTFT) and the end of the reply (time to last token, TTLT). Output tokens per second (OTPS) is estimated separately, by fitting the notebook's TTLT equation to the recorded runs.

**A thinking or text mark is missing.** Each is left out when no such text came.